**Linking evaluation events to a defined outcome**

To connect `span.outcome_evaluation_*` events in a Managed Agents session with the outcome that they evaluate, a client needs the `outcome_id` that those events refer to. The server creates this identifier, and it reaches the client on the Claude API's beta session stream when the `user.define_outcome` input event is echoed back. The event type of that echo is `BetaManagedAgentsUserDefineOutcomeEvent`.